"It should be pretty accurate" is all that a product manager has written under goals for a Claude-based system that sorts customer reviews by sentiment. His engineers ask what number counts as done. The evaluation answers in the Claude Cookbook guide "Retrieval augmented generation" (July 2, 2024) list quantitative success metrics for a model: F1 score, accuracy, precision, recall, and improvement over a baseline.

Accuracy is the share of all predictions that are right. Precision is the share of items given a label that deserve it, recall is the share of deserving items that receive it, and F1 combines those two. A baseline is the existing result to beat.

Specific targets should come from industry benchmarks, prior experiments, AI research and expert knowledge. He could take last year's classifier as the baseline, consult the support leads, and then commit to a figure, for example an F1 score of 0.85.